A consultant working in Google Slides asks Claude to pull points from a client's email and last month's Google Doc, and wonders why it cannot find them.

Claude for Google Workspace, in beta for Pro, Max, Ultra, Team, and Enterprise plans, reads the relevant parts of the open file plus whatever he has selected. Apart from content from connectors he turns on, it cannot see his email, his calendar, or other files in his Drive. To use outside material, he pastes it into the sidebar chat or attaches a file.

Spreadsheets are the exception. If he or his admin grants the Sheets permission for native Google charts, Claude can read, change, and delete any spreadsheet he can open. That access applies from all three apps: Docs, Sheets, and Slides.